Get Activity Summaries, the beta Claude API endpoint at `GET /v1/organizations/analytics/summaries`, caps the length of a request's date range. The span from `starting_date` (inclusive) to `ending_date` (exclusive) may be at most 366 days. Since the response holds one entry per day, the series contains no more than 366 entries. The endpoint is available to organizations on a Claude Enterprise plan and requires an API key with the `read:analytics` scope.